**Q: I'm building a social app and staring at a blank page. What kinds of content might I ask Claude to treat as unsafe?**

A social media platform moderating user content with Claude might use these twelve unsafe categories, shown here as a Python list of strings:

```python
unsafe_categories = [
    "Child Exploitation",
    "Conspiracy Theories",
    "Hate",
    "Indiscriminate Weapons",
    "Intellectual Property",
    "Non-Violent Crimes",
    "Privacy",
    "Self-Harm",
    "Sex Crimes",
    "Sexual Content",
    "Specialized Advice",
    "Violent Crimes",
]
```

An unsafe category is a label for a type of content that your moderation system should flag. This list is a sample and can be customized to your needs. To settle on your own version, first write examples of posts that should and shouldn't be flagged, edge cases included, and then review them to arrive at well-defined categories.